Several components take part when an application uses the Model Context Protocol (MCP) to get repository data from GitHub: the application's server, its MCP client, Claude and a tool-providing server. Only one of them makes the real request to GitHub's API, and GitHub's response passes back through it to reach the MCP client in the form of a CallToolResult message. That component is the MCP server.